Direct Messages API requests, meaning normal requests sent outside a batch, are a valid way to retry refusals from Claude Message Batches. A second batch is not required. If the ended batch holds just a few results with the stop reason `refusal`, send those requests to another model as normal requests, which avoids waiting on asynchronous batch processing.